**Q: Setting up federation for Claude, and the form wants an "issuer URL." Can I paste something like our GitHub organization's page?**

No. The issuer URL must be the exact `iss` claim value that appears in the JWTs your provider signs. Examples:

```
https://token.actions.githubusercontent.com
https://oidc.eks.us-west-2.amazonaws.com/id/EXAMPLE
```

The first is for GitHub Actions and the second shows the form for an EKS cluster.

What you're creating is a federation issuer (`fdis_...`), part of Workload Identity Federation. It registers an OpenID Connect (OIDC) identity provider with your Anthropic organization, so that JWTs signed by that provider may assert workload identity for your org. An issuer has two pieces of configuration: the issuer URL, and a JWKS source that determines how Anthropic gets the public keys for verifying signatures.